`enableWeakerNetworkIsolation` is a macOS option of Anthropic Sandbox Runtime (srt) that re-enables access to `com.apple.trustd.agent`. Go programs need that service to verify TLS certificates via the macOS Security framework. Turning the option on opens a potential data exfiltration vector through the trustd service, so it should be enabled only when Go TLS verification is required, for example when using `httpProxyPort` with a MITM (man-in-the-middle) proxy and a custom CA (certificate authority).